Seven tool names that follow the pattern `rdr-get-` appear together in one Claude marketplace listing: `rdr-get-entities`, `rdr-get-financial`, `rdr-get-issues`, `rdr-get-krd`, `rdr-get-peers`, `rdr-get-ratings` and `rdr-get-research-list`. An eighth, `rdr-ask-research`, uses "ask" in place of "get" and completes the group of tools with the `rdr-` prefix. All eight are part of the Fitch Solutions plugin for Claude.